# The life of a short-lived gateway token in self-hosted Claude Managed Agents

This passage follows one token on a self-hosted Claude Managed Agents server that uses `inference.provider: gateway` and `inference.credentials.supplier: oauth_exchange`. The short-lived token settings apply only under that supplier.

**Assertion.** The server begins at `inference.credentials.assertion.url`, a required setting that names an HTTP callback. The callback returns a signed assertion. If `inference.credentials.assertion.forward_metadata` names session metadata keys, their values reach the callback as `session.metadata` in the request body. The API caller wrote those values, so the callback should compare them with your own records.

**Exchange, if configured.** The `inference.credentials.exchange` settings are optional as a group. With none of them, whatever the callback returned goes to the gateway. With an exchange, the server trades the assertion for a token at the OAuth endpoint in `exchange.token_url`, sending the `exchange.grant_type`, for example `urn:ietf:params:oauth:grant-type:jwt-bearer`. An exchange needs both. Optionally, `exchange.scope` adds space-separated scopes, and `exchange.encoding` switches the request from `form`, the default, to `multipart`.

**Lifetime.** The setting `exchange.expiry` picks the clock. Its default, `expires_in`, takes whichever comes first: the response's `expires_in` or the token's `exp` claim. The value `jwt_exp` considers only `exp`.

**Retirement.** The server caches the token and drops it early, by the margin in `inference.credentials.renew_before`, which is `90s` by default. A token that lives 10 minutes is therefore used for about 8 minutes and 30 seconds, and the next model call gets another one. The margin has to stay below the tokens' lifetime, since the server refuses a token that is valid for less than the margin.